**Don't the Core Maintainers just appoint the Leads of the MCP Governance Working Group?**

No. The Model Context Protocol (MCP) Governance Working Group chooses its own future Leads, and the Core Maintainers ratify that choice afterward. Selection is by working group consensus under the standard decision-making process, which starts with lazy consensus and falls back to a formal vote. Ratification is needed because the table that lists the group's leadership is itself part of the group's charter. Putting a new name in that table changes the charter, so the Core Maintainers approve the new Lead as a charter amendment.